**I heard PwC still has people check decks made with Claude for PowerPoint before clients see them. True?**

Yes, according to Sanjay Subramanian, Anthropic Alliance Leader and Principal at PwC US. In a statement Anthropic published on December 16, 2026, he said: "Every deliverable still gets human review before it reaches a client."

Subramanian explained that PwC's teams use Claude for PowerPoint within the Microsoft 365 tools they already rely on every day, "raising the bar on how we turn complex analysis into clear, compelling stories for clients." He said PwC's people focus their effort where clients see significant value, which he listed as "testing the thinking, sharpening the insight and shaping the recommendation."